**Does the region have to be a specific one like us-east5? I'd like to use the EU multi-region, and our firewall only allows listed hostnames.**

A single region isn't required. For Claude Desktop on 3P with Google Cloud's Agent Platform (formerly Vertex AI), the region value can be any of three forms: one region such as `us-east5`, a multi-region (`eu` or `us`), or `global`. So `eu` is valid for you.

Your firewall does need attention, though. For multi-regions and for `global`, the app sends inference to a different endpoint host than it does for a single region. Because you allowlist egress by hostname, check the inference provider egress hosts for Claude Desktop on 3P and make sure the host for your choice is allowed. The configuration key for the region is `inferenceVertexRegion`.